A developer on a tutoring platform is trimming a script that points a Claude workspace at the company's bucket. She deletes the review setting, assuming that choosing a bucket handles it the way saving in the Claude Console does.

The Admin API behaves differently. Enterprise Frontier Safeguards (EFS, in beta) needs Anthropic Human Review off, and attaching a customer-owned storage bucket through the API doesn't switch it off alone. Set `inference_data_privacy.human_review` to type `disabled` in the same request, as this Python call does:

```python
workspace = client.beta.organization.workspaces.update(
    "wrkspc_01JwQvzr7rXLA5AGx3HKfFUJ",
    inference_data_privacy={
        "safeguards_storage": {
            "type": "external",
            "external_storage_id": "estrg_01SDCCSbTxrXDpWc1phhtcfK",
        },
        "human_review": {"type": "disabled"},
    },
    betas=["efs-2026-10-01"],
)
```

An attach that leaves review on can fail with `human_review_on_with_external_storage`. Once review is off, the tutoring company's own team reviews the workspace's Safety Cases.